The default models in Anthropic's commerce-agents repository (Claude Commerce Agents) are set per config field. The shopping agent and the merchant agent each have their own `model`, and `memory_model` has one default. These ids are written the same way on the Anthropic API and on gateways.

```
Shopping model   claude-sonnet-5-5
Merchant model   claude-opus-5-5
memory_model     claude-haiku-4-5-20251001
```